# Troubleshooting: odd or missing values in a `network` update entry

**Context.** In the Claude Compliance API feed (`GET /v1/compliance/activities`), an `environment_updated` activity identifies the changed environment in `environment_id` and lists its field-level changes in `updates`. An entry of type `network` covers a change to the networking mode, to the host allowlist, or to whether package-manager or MCP server egress (outbound traffic) is allowed.

**Symptom: the mode is `custom_only` or `package_managers_and_custom`.** Both are earlier forms of `limited` and may appear on older records. The fields `previous_value` and `current_value` accept five values in all: `"limited"`, `"unrestricted"`, `"unspecified"`, `"custom_only"` and `"package_managers_and_custom"`. A parser that knows only the first three will miss the older forms.

**Symptom: an egress flag has no value.** The booleans `previous_allow_mcp_servers`, `current_allow_mcp_servers`, `previous_allow_package_managers` and `current_allow_package_managers` are optional. Each is unset when the networking mode on its own side of the change has no such setting. Read an unset flag as "not applicable to that mode", which is different from `false`.

**Symptom: only one side has a host count.** `previous_num_allowed_hosts` depends on the earlier mode and `current_num_allowed_hosts` on the new mode. Whichever mode carries no allowlist leaves its count unset.

**Symptom: `num_added_hosts` and `num_removed_hosts` are both unset although the network changed.** These two counts need an allowlist on both sides. If either the old or the new configuration carried none, they are unset.

**Symptom: no host names appear.** The `network` entry describes the allowlist through the four counts above and has no field for the hosts themselves.